A department head is writing onboarding notes for staff who will use an AI workflow for study design, and he wants to describe what they should see when a run ends.

For the clinical-trial-protocol-skill (GitHub repository anthropics/life-sciences), the ending depends on the mode. In Research Only Mode, the skill tells Claude to display the location of the research summary and offer to continue with the full protocol. In Full Protocol Mode, it tells Claude to congratulate the user and display the protocol's location along with next steps. The final output also includes a reminder of the disclaimers, which state that the protocol is preliminary and is not an official FDA or IRB determination or approval. His notes can tell staff to expect a file location, a way forward and that reminder.